**Comparing a folded system with the last kept variant**

To learn whether replacing a subagent with a skill and tools helped or hurt, the new system needs an eval score next to the version that was most recently kept. The procedure runs the eval as a new variant, records the edit in `change.md` inside that variant's directory (what changed goes on line one), and passes both variants to a comparison script:

```bash
python3 <skill folder>/scripts/compare.py .claude/hillclimb/<flow> <last kept variant> <this variant>
```

These are the opening measurement actions of Step 3, "Fold a subagent into the main agent", in Anthropic's anthropics/single-agent-loop-kit repository on GitHub.